**When the Cookbook compares its classification prompts in Promptfoo, does somebody grade Claude's answers by hand? And how is it a fair fight?**

Nobody grades by hand. In the Claude Cookbook guide "Classification with Claude," Promptfoo (an open-source LLM evaluation toolkit) automatically compares each prediction with the ticket's ground truth label, the known correct category, and marks it pass or fail.

Fairness comes from holding the data constant. Every configuration runs on the same test set of 68 insurance support tickets. That covers all three prompt approaches: Simple, RAG (retrieved examples added to the prompt), and RAG w/ CoT (retrieval plus step-by-step reasoning). In the recorded run on `claude-haiku-4-5`, it also covered five temperature settings, an axis that applies only to that run because current models do not accept `temperature`.